Component View in the Zoom Meeting SDK for Web renders an embeddable UI inside a custom container element, which the app supplies to `client.init()` as `zoomAppRoot`. Client View works differently: it renders a full-page UI, and its container is the automatic `#zmmtg-root`. A Component View app picks its own element like this:

```javascript
const meetingSDKElement = document.getElementById('meetingSDKElement');

await client.init({
  zoomAppRoot: meetingSDKElement,
  language: 'en-US',
});
```